**Q: My coding agent on Claude Sonnet 5.5 should only gain its database tool after the user logs in. I've been told the tool list has to stay frozen, so how does the tool ever appear?**

Through a message at the end of the conversation. Claude Sonnet 5.5 has preserved thinking, meaning that edits to `tools` (deferred tools aside) invalidate earlier thinking. The Claude API offers two block types for this situation: `tool_addition` and `tool_removal`.

After the login, append a system message containing a `tool_addition` block, and send the beta header that matches your case. Taking a tool away works the same way with `tool_removal`. The top-level `tools` array stays identical on every request. Use this method too when an MCP server or a plugin connects partway through a conversation.